Generating 500,000 output tokens runs to $10 USD in a batch, $20 at the standard rate, and $40 in fast mode. The per-million prices behind those figures are $20, $40, and $80 USD, and they belong to Claude Fable 5.2 and Claude Mythos 5.2 alike. At the $50 per million standard output price of Claude Fable 5.1 and Claude Mythos 5.1, that volume would cost $25.